**Workaround idea: if a member's instructions are withheld in the Compliance API, can I have them retype and save everything so it shows up?**

No. Once the user preferences endpoint (beta, Claude Enterprise only) withholds someone's instructions, it handles that person as having none, and text saved afterward doesn't lift that. Withholding follows from certain domain-claim outcomes or from a personal-data move started before September 1, 2026 (UTC).

After the re-save, the default response still omits the member. With `include_unset=true` the record still looks like this:

```json
{
  "user": {
    "id": "user_01WxYzAbCdEfGhJkMnPqRsTu",
    "email_address": "priya@example.com"
  },
  "conversation_preferences": null,
  "cowork_global_instructions": null
}
```

Both the claude.ai value and the Cowork value stay `null`, whichever one the member edited.